A 409 response from `POST /v1/organizations/ip_allowlist`, the beta IP allowlist update in the Claude Admin API, is returned when two conditions hold: the `ip_ranges_version` sent no longer matches the stored list, and the request would change that list. Nothing is saved. To recover, read the list again, apply the intended change to the fresh copy, and send the result.